The second decision rule of a measured latency search, which weighs many latency changes to a Claude API workload on an eval, has two parts. One is the quality bar as a number, either the bar the user chose or the default. The other is a test for clearing it, for example that the lower end of the interval over tasks is at or above the bar. The bar decides what is kept and never decides what is tested.